Walking through a workspace's dreams page by page in the Claude API takes a loop: request once without a cursor, read the cursor the response hands back, send it with the next request, and stop when the cursor is `null`. On the beta List Dreams endpoint, `GET /v1/dreams`, the cursor arrives in the response field `next_page` and goes back out in the query parameter `page`.